The Noteplan MCP server, a Claude marketplace plugin for the NotePlan app on macOS, provides twelve tools. In the order that its listing gives them, they are:

```
noteplan_get_notes
noteplan_manage_note
noteplan_edit_content
noteplan_paragraphs
noteplan_search
noteplan_folders
noteplan_filters
noteplan_eventkit
noteplan_memory
noteplan_ui
noteplan_plugins
noteplan_themes
```

Every one of the twelve names begins with the prefix `noteplan_`, and the list runs from `noteplan_get_notes` to `noteplan_themes`.